# Encryption keys in an Enterprise Frontier Safeguards deployment

Three kinds of key can come up when an organization sets up Enterprise Frontier Safeguards (EFS), a beta offering, on Claude Models on Google Cloud (Anthropic managed).

The **Anthropic-managed key** is what a workspace uses when the organization supplies no key for it. This default exists because your own encryption key is an optional resource. Your own storage bucket, by contrast, is required for EFS.

The **bucket's own key** is created together with the Google Cloud Storage bucket.

The **customer-managed key** is one that you create in Google Cloud KMS in order to encrypt a workspace's data with your own key. It has to be a different key from the bucket's key.

## Registration comes first

Registering happens on the Claude Console's Data retention page (platform.claude.com/data-controls/retention) with **Organization** selected at the top, which is also where the bucket is added. The key goes under **Encryption keys**. In the customer-managed key instructions, follow the **Claude Platform** tab and stop when you reach **Attach the key to a workspace**.

## Attachment comes with EFS

The key joins a workspace while EFS is being turned on. On the Data retention page, you switch the selector from **Organization** to the workspace, select the **Enterprise Frontier Safeguards** card and your storage, and pick the key under **Encryption key**. An attached key stays attached permanently, so read the limitations of customer-managed keys before you save or create the workspace.

## What the audit trail omits

A change to a workspace's key on the Data retention page isn't recorded in Cloud Audit Logs. The same holds for changes to the workspace's storage or Anthropic Human Review, to storage destinations, and to the policy for new workspaces.